**Enterprise Admin API keys and private projects**

An Enterprise Admin API key reaches further than a person does when it works with project tags, the labels such as `cost_code` that classify Claude Enterprise usage and cost. The key reads and sets tags on private claude.ai projects too. Plan for this reach before building on the Admin API for project tags, which is in beta for eligible Claude Enterprise organizations.